A marketing agency runs a separate Claude Managed Agents agent for each client. Every new client means touching four folders, and a developer would rather keep each client's files side by side.

`ant apply` (Anthropic CLI, `ant` 2.18.0 or later) supports one directory per agent, under `agents/<agent-name>/`:

```
agents/bakery/agent.md
agents/bakery/environment.yaml
agents/bakery/vault.yaml
agents/bakery/deployment-weekly.yaml
```

`agent.md` holds the agent, with the environment, the vault and any `deployment-<name>.yaml` file beside it. A file named for its kind alone takes the directory's name, which here is `bakery`.

The vault file must contain `type: vault`, because a filename never makes a vault and this file sits outside `vaults/`. To sync the client, she names its files:

```sh
ant apply agents/bakery/agent.md agents/bakery/environment.yaml
```

The vault and deployment files can be named in the same way.